**Q: `NOT ACTIVE`, exit code 3, from an accelerated tool in Binder Gauntlet. Did it quietly switch to the regular version?**

It did not. According to the guide for Binder Gauntlet, the binder-design skill in anthropics/life-sciences, a kit never silently falls back to the unmodified tool. When a tool from the accelerated release prints `NOT ACTIVE` and exits with code 3, the kit's mode cannot start on that machine.

Read the reason printed on the `NOT ACTIVE` line. Most kits also have a dry run that shows what would start on your machine:

```bash
bash run.sh check
```

Then either fix what the line names or choose another mode. If you switch modes, use the new one for the controls too, meaning the known binders and non-binders that go through the same screen as your designs.